The Binder Gauntlet template statement, a declared use case that organisations adapt from Anthropic's anthropics/life-sciences repository, declares computational design and in-silico screening of de novo protein binders against named targets in the organisation's discovery portfolio. It places that work under two categories published by the program that reviews declared use cases. One is "Drug and countermeasure discovery and preclinical support", and the other is "Bioinformatics, computational biology, and research data infrastructure".